An automation engineer is scraping tool names out of colored terminal output with regular expressions, and the script breaks whenever the layout shifts.

`mcpdo`, the experimental MCP Inspector connection client, has a format made for scripts and agents:

```bash
mcpdo @my-server tools/list --format json
```

`--format json` prints the payload pretty-printed, and it is not wrapped in a `{ result }` envelope, so his parser reads the fields at the top level. The default, `--format text`, is meant for people. It applies ANSI styling when writing to a TTY, unless `--plain` is passed or `NO_COLOR` is set. When he wants readable output without colors at his own terminal, `mcpdo @my-server tools/list --plain` gives him that.